A tour operator's agents already book guides through one tool server. The company is now starting a second, separate installation of agents for its winter season and hopes to reuse the same login space.

It can't. With Keycloak as the authorization server for self-hosted Claude Managed Agents, another deployment needs its own realm, and so does another MCP server (the server that exposes tools). A realm serves only one deployment's agents and one MCP server with one tenant.

The reason is that Keycloak doesn't check `resource` in workload authorization grants, and the narrow realm takes the place of that check. In a shared realm, one MCP server can get a token that another accepts. The tour operator creates a new realm for the winter deployment and runs the realm setup again there.